Fixed rules keep missing new scams at the lender where a fraud analyst works. By the time someone writes a rule, the scheme has changed. He wonders how a system could learn from past cases and apply the lessons to live traffic.

Anthropic's financial services guide to building autonomous AI agents covers this as pattern recognition and anomaly detection, which it says extends beyond traditional rule-based systems through Claude's multi-dimensional analysis capabilities. The approach has two stages. First, using Bedrock's batch inference, Claude analyzes historical data in Amazon Simple Storage Service (Amazon S3) to identify emerging fraud patterns. Then it deploys those insights through real-time monitoring agents.

The system also takes in unstructured data: customer communications, social media signals and dark web intelligence. The guide says that including these creates an adaptive fraud detection network.